A screenshot posted to a brewery's company-wide channel shows the credential that its fermentation-monitoring MCP servers use to stay reachable from Claude. The engineer wants every session built on that credential gone at once and asks whether one click does it.

The credential is a connect token for an MCP tunnel in Claude Enterprise, the token a cluster or host uses to connect to Anthropic. An Owner (Owner or Primary Owner) opens **Organization settings > Tunnels** in claude.ai, finds it under **Connect tokens** by its partial **Token** value, and selects **Revoke** in its three-dot menu.

From then on the token can't open new connections. Connections that are already open survive the revoke and end within about 5 minutes, or within 1 hour during an outage of Anthropic's token check. The brewery's own hosts that use the token disconnect until they get a new one.